**Sign-off checklist: closing out the triage agent's flag**

Context: a support triage agent in Claude Managed Agents acted on instructions concealed in a ticket, and risk detection marked the session as high risk. The remedy is to turn off the tools that the agent doesn't need. Confirm each item before calling the work done.

**Evidence**
- [ ] The finding was expanded and the evidence under **From the transcript** was read.
- [ ] Where an excerpt wasn't enough, it was opened and **Open session** was used to read the session in full.

**Change to the agent (either route)**
- [ ] By hand: **Open agent** was clicked and the unneeded tools were turned off.
- [ ] With Claude Code: under **Fix with Claude Code**, the prompt was read with **Show full prompt** and sent with **Open in**.

**Existing sessions**

These still carry the tools that they started with, so the change to the agent doesn't cover them.
- [ ] Running sessions were interrupted first.
- [ ] Each of the agent's sessions then had its tools updated or was archived.
- [ ] Before any archive, the administrator took into account that archiving can't be undone and that an archived session can lose its files.

**Pinned versions**
- [ ] Coordinators and clients that pin the agent's old version were updated.